**Q: I'm on Max and I don't think I've been given the new projects yet. Does that mean I can't copy my Dispatch history into a project?**

You can still copy it. "Copy to project," an option for saving data from the retired Dispatch feature in Claude Cowork, is offered on Pro, Max, and Ultra plans and doesn't require you to have the new version of projects beforehand. Copying switches it on for you, which can take a few minutes. The option creates a private project named "Claude Dispatch" and uploads the Dispatch data from your computer to your Claude account. You'll find it in Claude Desktop under Settings > Desktop app. Accounts with zero data retention or other compliance restrictions can only download, and organizations with the HIPAA configuration applied can't copy or download.